A document that exists only on disk has not been seen or checked by the person reading the conversation, so Claude is instructed to put each document into the reply in full. An extra Word or Excel copy is allowed; a `.txt` copy is not. Two related rules apply: an approver's name must be asked for instead of read from the account, and a record passed to another skill is saved and summarised, with no raw YAML pasted. These rules appear in the design-space-explore skill of Anthropic's Claude for Manufacturing plugin.